**Catching an untrusted certificate before it reaches the proxy**

An untrusted server certificate is invisible to the proxy in a Claude Enterprise MCP tunnel. Deploy one, and the stack gives every appearance of health even as each request fails. Since that appearance proves nothing about the certificate, test it ahead of deployment. Begin by establishing that your certificate authority is active on the tunnel, then use OpenSSL 3 on the certificate and key. This server certificate check is required for each certificate that you issue yourself.